**Unfamiliar text in a request log**

Hana is debugging why Claude followed a certain convention, so she reads a logged API request from Claude Code. Inside a user message she finds a block of tagged text that no one on her team typed. In a teammate's log from a different model, her search for that tag finds nothing.

The block is a system reminder, a message Claude Code adds to the conversation to give Claude context such as CLAUDE.md content or the list of available skills. In a logged request it takes one of two forms. It appears wrapped in tags inside a user message:

```text
<system-reminder>
...
</system-reminder>
```

On some models it appears instead as a separate message with the `system` role. Hana's log search should check for both: the `<system-reminder>` tags within user messages and standalone `system` role messages.